# Worked example: one pause, one resume

This example follows a request to `claude-opus-5-6` with Resumable Messages, the Claude API beta that continues a paused turn with a resumption token. The user asks for a 20,000-word guide to SQL indexes. The response completes a `thinking` block and reaches `max_tokens` inside a `text` block:

```json
{
  "id": "msg_01XFDUDYJgAACzvnptvVoYEL",
  "type": "message",
  "role": "assistant",
  "content": [{ "type": "thinking", "thinking": "", "signature": "EqQBCgIYAhIM..." }],
  "incomplete_content": [{ "type": "incomplete_text", "text": "An ind", "citations": null }],
  "stop_reason": "max_tokens",
  "stop_details": {
    "type": "max_tokens",
    "resumption": { "type": "available", "token": "Er0BCkYIBxgC..." }
  }
}
```

Only the thinking block is finished, so it is the only entry in `content`. The token sits under `stop_details.resumption`. The fragment "An ind" appears in `incomplete_content`, which is informational, and its items never go back into `messages`.

To continue, the application places the thinking block in one `assistant` message at the end of `messages` and repeats the request with the `resumption-2026-10-08` header and `"resumption": {"type": "enabled", "token": "Er0BCkYIBxgC..."}`. Had `content` been empty, `messages` would have gone out unchanged.

When the text block completes, it arrives in `content` whole, with the output from before the pause and the new output together. The application has nothing to concatenate. If the second response pauses too, its complete blocks join the existing `assistant` message rather than a new one, and the next request uses the newer token.